**Q: Reviewing a colleague's Python agent. They edit the dict from `generate_tool_call_response()` and move on to the next iteration. Is a step missing?**

Yes. With the beta tool runner in Claude's Python SDK, an edited tool response should be handed back through `runner.append_messages()`. That call takes two things, the assistant message for the current turn and the modified response, and it is what stops the runner from auto-appending the original tool result.

```python
for message in runner:
    if message.stop_reason == "tool_use":
        tool_response = runner.generate_tool_call_response()
        if tool_response is not None:
            # ...edit tool_response["content"] here...
            runner.append_messages(message, tool_response)
```

Your colleague may be thinking of the TypeScript runner, which appends a result that was changed in place without any extra call.